**Q: My target company has booked a restructuring charge every year. I assume datapack-builder still adds those back, since restructuring is a standard add-back?**

It does not. Under the datapack-builder skill in Anthropic's investment-banking plugin, restructuring charges are added back to EBITDA only when they are truly non-recurring, for example a facility closure or one-time severance. A company that restructures every year does not qualify. When an add-back is made, the specific nature of the charge and the rationale for treating it as non-recurring must be documented. The skill gives this sample wording: "2023 restructuring: $3.0M facility closure, documented in source materials, one-time event".